Which study results will participants receive, and when are endpoints assessed relative to a dose of rescue medication? A protocol should answer the first question for study-specific procedures such as imaging or laboratory evaluations, and the second only if it is applicable to the trial. Both answers go in Section 8.1, Efficacy Assessments, according to `FDA-Clinical-Protocol-Template.md`, the template asset of the clinical-trial-protocol skill in the anthropics/healthcare GitHub repository.